A dashboard designer at a nonprofit is choosing colors for a chart of Claude Tag data and needs one color per category. The one-line type signature she found names three values and ends in "or 2 more", so she does not yet know how large her legend must be.

That signature belongs to `BetaAnalyticsClaudeTagCategory` in the Claude API's beta organization Analytics API:

```
BetaAnalyticsClaudeTagCategory = "dm" or "engaged" or "monitoring" or 2 more
```

The two values that the line hides are `"proactive"` and `"scheduled"`. The full set has five values: `"dm"`, `"engaged"`, `"monitoring"`, `"proactive"` and `"scheduled"`.

A legend built from the short signature would leave two categories without a color. She assigns five colors and keys each one to the exact lowercase string.